During review at a fleet-tracking startup, an engineer objects to a patch: it removes a map-service key that had been written into a tool description, and doing so costs every running Claude API conversation its earlier reasoning. He proposes leaving the key in until those conversations end.

Safety and privacy come before preserved thinking, the reasoning blocks that Claude reuses while the conversation before them stays unchanged. A secret, or personal data that must be deleted, comes out of `system`, `tools`, and every message and summary that holds it. The `thinking` and `redacted_thinking` blocks after its first appearance are then deleted. Because this key sat in `tools`, that means all of them.

The patch should ship. If a later audit of history edits flags this change, it is an intended removal and not a defect to undo.